The setup looked finished to a developer building a museum collections assistant. He clicked the create button in the Claude Console, received an ID and a domain, and expected his Claude agent to reach the private archive MCP server. Nothing connects.

With MCP tunnels on Claude Platform (research preview, access by request), creating a tunnel does not establish any connectivity. The Console provisions the tunnel and opens its detail page. Connectivity occurs once two conditions hold: the tunnel stack, deployed inside your network with Helm or Docker Compose, dials in with the tunnel token, and a CA certificate is registered on the tunnel.

So he deploys the stack. With programmatic access, it fetches the token and registers the CA certificate automatically. In the manual flow, he retrieves the token, generates and registers the CA certificate, and gives the stack the token and his server certificate as secrets.